**Model IDs supported by thinking with tool use**

Thinking with tool use, the Claude Platform feature that combines reasoning blocks with tool calls, supports 20 model IDs across five families.

- Fable: `claude-fable-5-2`, `claude-fable-5-1`, `claude-fable-5`
- Mythos: `claude-mythos-5-2`, `claude-mythos-5-1`, `claude-mythos-5`, `claude-mythos-preview`
- Opus: `claude-opus-5-6`, `claude-opus-5-5`, `claude-opus-5`, `claude-opus-4-8`, `claude-opus-4-7`, `claude-opus-4-6`, `claude-opus-4-5-20251101`
- Sonnet: `claude-sonnet-5-6`, `claude-sonnet-5-5`, `claude-sonnet-5`, `claude-sonnet-4-6`
- Haiku: `claude-haiku-5-5`, `claude-haiku-4-5-20251001`

Two of these IDs, the ones for Claude Opus 4.5 and Claude Haiku 4.5, end in a date suffix.